**The first request made by `get_forecast` (Python MCP weather server)**

`get_forecast`, a tool in the Model Context Protocol (MCP) weather server tutorial for the Python SDK (2.4.0 or higher), takes a `latitude` from -90 to 90 and a `longitude` from -180 to 180. Its first step is to request the forecast grid endpoint of the National Weather Service (NWS) API through the `make_nws_request` helper. Both coordinates are formatted with `:.4f`, because NWS redirects coordinates that have more than 4 decimal places.

```python
NWS_API_BASE = "https://api.weather.gov"

points_url = f"{NWS_API_BASE}/points/{latitude:.4f},{longitude:.4f}"
points_data = await make_nws_request(points_url)
```